**Five file types and Claude's label check**

Word, Excel, PowerPoint, PDF, and MP4 are the only five file types that get checked for blocked Microsoft Purview sensitivity labels when Claude works through its Microsoft 365 connector. Files of any other type aren't checked by the connector. Anthropic stated this limit on November 18, 2026 when it announced sensitivity label blocking, the best-effort Claude Enterprise public beta that keeps Claude from reading Microsoft 365 content carrying labels an organization has picked.